**What a bug report for terraform-provider-anthropic should contain**

Five things belong in a bug report for the Anthropic Terraform provider: how to reproduce the problem step by step, what was expected to happen, what actually happened, details of the environment, and any relevant logs or error messages. The report is filed by opening an issue on GitHub for anthropics/terraform-provider-anthropic. Someone who has a question instead of a problem to report should start a GitHub discussion.